Nobody at a podcast network remembers what the running set of containers is called, and the developer updating the episode-lookup assistant would rather not guess.

The no-gap Docker Compose change for a Claude Enterprise MCP tunnel runs two Compose projects side by side, so it records both names in shell variables, from the install's deployment directory:

```bash
OLD=$(docker compose config | sed -n 's/^name: //p'); NEW=mcp-tunnel-$(date +%s)
```

`OLD` takes the current project's name from the `name:` line in the output of `docker compose config`. `NEW` names the second project: `mcp-tunnel-` followed by the output of `date +%s`. Later commands pick a project with `-p "${NEW:?}"` or `-p "${OLD:?}"`, and every step runs in that same shell. The final step's command ends with `unset OLD NEW`, clearing both. The procedure applies only when its four conditions hold; otherwise the change deploys with a gap.